`resources.file` is one kind of entry in the `resources` list of the `anthropic_beta_deployment` data source in the Anthropic Terraform provider. That list describes what gets attached to sessions created from a Claude Managed Agents deployment. A file entry carries two read-only string attributes. `file_id` holds the ID of a previously uploaded file, and `mount_path` holds the location of that file in the container. The default for `mount_path` is built from the file's ID:

```
/mnt/session/uploads/<file_id>
```